**Start folder of tmux and iTerm2 teammates**

tmux and iTerm2 teammates in Claude Code start in the session's folder. Claude Code 2.1.325 (November 13, 2026) made that change; before it, they began wherever the shell had last run `cd`. New sessions created from the agents view, the one opened with ←, were changed in the same way.